**Hosting an Agent SDK agent for many tenants or with full control**

Multi-tenant service, a regulated environment and a need for full control are the three reasons to run a Claude Agent SDK agent on a cluster that you own, rather than on a single VM or a managed serverless host. The Claude Cookbook's hosting guide for its Python research agent, dated May 22, 2026, assigns these cases to tier 3, which is Kubernetes.